A customer that pays Anthropic for Claude usage in a third-party app might expect its own IP allowlists, encryption keys, and data retention settings to govern those calls. They don't, because the calls execute in the platform's organization, under the agreement between that organization and Anthropic. For the same reason, every linked customer draws on one shared set of rate limits, model access, and service tier belonging to the platform. This split, where billing alone goes to the customer's Claude Console organization, is how the linked billing beta works.